**Does the Zoom plugin for Claude have anything on transcribing a backlog of stored recordings?**

Yes. The partner-built Zoom plugin for Claude, which lives in Anthropic's GitHub repository anthropics/knowledge-work-plugins, has a scribe skill with an example titled "Batch Job + Webhook Pipeline". Inside the plugin directory, the file is `skills/scribe/examples/batch-webhook-pipeline.md`. Its guidance on when to choose this approach is one line: "Use batch mode when you need to process stored archives asynchronously." A backlog of existing recordings fits that description. The example covers the Zoom Scribe batch flow, a curl request that submits a job against audio in S3, and a JavaScript function for verifying the webhook signature.